**What do I end up with after working through the adversity planning skill in Anthropic's Bio-Research plugin?**

The Adversity Response Planning skill produces a three-page Adversity Playbook. Page 1, Anticipated Crises, is a table with columns for crisis, likelihood, impact, timeline and growth opportunity. Page 2, Upgrade Strategies, covers each high-priority crisis under five headings: the crisis, the fix strategy, the upgrade strategy, an alternative path if the fix doesn't work, and the ensemble position, meaning how it fits in the family of possible projects. Page 3 holds the Resilience Rituals, which include a weekly check-in and a crisis protocol.